Each week a wholesale bakery's agent needs that week's supplier price lists, which differ from one job to the next. Its tools run on the bakery's own server, and the developer's first instinct is to attach the lists when creating the job.

That request will be refused. In Claude Managed Agents (beta), a session that targets a self-hosted environment can carry only `memory_store` resources. Including a `file` resource produces a 400 error:

```text
Environment env_... is a self-hosted environment. `resources` are not supported with self-hosted environments.
```

The route to per-session input on a self-hosted environment is to stage files for the session. The developer drops the `file` resource from the request and stages the price lists instead. A scheduled deployment aimed at the same environment can't attach `file` resources either.